**Public and private prospects in the S&P Global Sales/BD tear sheet: a comparison**

The Sales / Business Development tear sheet, a pre-meeting company briefing produced by the tear-sheet skill of the partner-built S&P Global plugin (anthropics/financial-services), changes shape with the kind of company it covers.

| Part | Public company | Private company |
|---|---|---|
| Ticker and exchange | Shown | Omitted |
| Market cap | Shown | Omitted |
| FY EPS (earnings per share) or EPS guidance | Shown | Not shown |
| Financial Snapshot | Up to three rows: revenue, gross margin %, employees | May hold only revenue and employees |

The rest of the header does not depend on public status. It is one horizontal band across the top with the company name in large, bold type, HQ, industry or sector, employees, latest annual revenue rounded to the nearest $B or $M, and one headline metric such as adjusted EPS or EBITDA margin. FY revenue guidance appears if earnings data provides it. Enterprise value and beta stay out in both cases, since a sales audience doesn't need them.

The larger difference lies in the narrative. The skill's reference file expects its three starting queries to return rich results for well-known companies, while the strategy/earnings query and the relationships/news query may be sparse for smaller or private ones. It accepts this, reasoning that Claude frames whatever is available usefully. Where no earnings call data exists, which is common for private companies, Strategic Priorities & Management Commentary is replaced by "Recent Developments", drawn from whatever news or announcements the tools return.

The Financial Snapshot compares the prior and latest fiscal years with the year-over-year change. It leaves out EBITDA, EV (enterprise value) multiples, the balance sheet and net income; a rep who needs deeper financials can request the equity research version.